**Claude made my interactive PDF form and the layout is great, but I forgot our logo and colors. Do I need to start over?**

You can keep going in the same conversation. After Claude creates an interactive PDF form, follow-up prompts let you specify any additional design or formatting changes you want. Upload your company logo and brand colors, then say what should change and what should stay. For example:

```
I've uploaded our company logo and brand colors—can you update the PDF to include both? Keep the current layout but match our style guide.
```

That prompt asks Claude to add both brand elements and follow the style guide while leaving the layout you already like in place.